Pendo's finance and people analytics teams use Claude Code for everyday work, according to Zain Lakhani, the company's Chief AI Officer. He listed three activities in Anthropic's customer Q&A with Pendo: "They're querying financial data, building board memos, creating dashboards." The two teams were his examples of how Claude Code is used beyond engineering at Pendo, a company that provides product analytics and AI tools.